**I'm new to this, and my stream is a jumble. Some messages seem to come from the main agent and some from its helpers. Can I tell them apart in TypeScript?**

Yes. In the TypeScript Claude Agent SDK those helpers are called subagents, and a streamed message with `parent_tool_use_id` set comes from within a subagent's context. To tie the message to a particular subagent, use `agent_id`. On assistant and user messages it matches the `task_id` on that subagent's `task_started` and other task events. The `agent_id` field requires TypeScript Agent SDK v0.3.292 or later, and it stays the same when you resume the subagent.

```typescript
// inside: for await (const message of query({ ... }))
const msg = message as any;
if (msg.parent_tool_use_id) {
  console.log("  (running inside subagent)");
  if (msg.agent_id) {
    console.log(`  agent_id: ${msg.agent_id}`);
  }
}
```